**I was handed a private key and told that it's "for the JWT flow." What do I put for `type` on the Claude Tag Bundle credential?**

If it is a private key for the OAuth 2.0 JSON Web Token (JWT) bearer flow, use `oauth2_jwt_bearer`. Despite the similar name, `bearer` is for something else. In the Claude Tag API, a beta for Claude Enterprise organizations only, the secret that you hold determines the type:

| Secret | `type` |
| --- | --- |
| Private key for the OAuth 2.0 JWT bearer flow | `oauth2_jwt_bearer` |
| Key file of a Google Cloud service account | `gcp_service_account_key` |
| Username and password | `basic` |
| API key or token sent in an HTTP header | `bearer` |

Confirm what you received before choosing, since a Google Cloud service account's key file has its own type.